**Case study: an Agent SDK app that still had to migrate**

A small team built a coding assistant on the Claude Agent SDK with Claude Opus 5.5. Because the SDK managed the conversation history, they assumed preserved thinking, the check that each replayed `thinking` block matches the system prompt, tools and messages that preceded it, could not affect them.

The assumption covered half of the condition. An Agent SDK app is exempt only when the SDK manages the history *and* the system prompt given to it stays the same. Their app pasted the current contents of a project notes file into the system prompt on each request, so the prompt changed whenever the notes did. Had the history been managed by Claude Code, claude.ai or Claude Managed Agents, there would have been nothing to migrate.

The proposed fix took the notes file out of `system`. A reviewer flagged it: moving a file out of the system prompt changes what Claude is told or trusts, so it is not a behavior-preserving fix and calls for an eval. The same would apply to cutting back on reminders. Only a safety fix may skip the wait, and this was not one.

The team had no eval. They did not halt. They stated the gap at the top of their report, used the count of dropped thinking blocks as their measurement, and went ahead proposing fixes that simply removed history edits. They scheduled a minimal eval for the notes change alone, since only it fell among the behavior-changing kinds: a new compaction scheme, dropping thinking at a boundary, or altering what Claude is told or trusts.